A participant in a drug trial mentions a mild headache during a routine visit. The new study coordinator asks the site investigator how quickly the company running the trial has to hear about it.

For a nonserious adverse event, the answer is in the trial's own protocol. Section 8.3.5 (Adverse Event Reporting) of the FDA clinical protocol template in Anthropic's clinical-trial-protocol skill quotes 21 CFR 312.64(b): "...The investigator must record nonserious adverse events and report them to the sponsor according to the timetable for reporting specified in the protocol". The investigator therefore has two duties: record the event, and report it to the sponsor on the protocol's timetable. Because the regulation points back to the protocol, the template tells protocol writers to describe adverse event reporting procedures, including timeframes. The coordinator opens the protocol to find the timetable that applies to the headache.